Dev, a finance analyst, just had Claude package his design standards for reuse. He is skeptical that it changes anything and wants visible proof before relying on it for leadership meetings.

His package is a design Skill in Claude, and he can test it with a side-by-side request, for example: "Let's test this skill. Create a quarterly performance dashboard. Use the design elevation process and show me both the initial functional version and the elevated result so I can see the difference." Comparing the two versions shows what the Skill contributes. The Skill also serves to evaluate and enhance existing work, since Claude can recreate an output by applying the Skill's integrated techniques. Code execution and file creation must be on in Settings > Capabilities > Skills for Claude to use it.